# Decision Guide: Should This Claude Task Be Parallelized?

In a parallelization workflow, an application splits a complex task into specialized sub-tasks, sends them to Claude simultaneously, and merges the results in a final aggregation step. The questions below help decide whether a task suits that structure.

**Can the task be broken into independent sub-problems?**
The pattern works well under this condition. Three situations are typical signs:

- Claude is being asked to consider multiple options.
- Claude has to perform several types of analysis.
- Claude is handling different aspects of the same problem at the same time.

**Would each piece gain from its own prompt?**
Parallelization is especially useful when every sub-task benefits from specialized prompting. In an app that recommends a material for a part, for instance, the criteria for judging metal can be written separately from those for judging a polymer.

**Does every possibility need thorough coverage?**
When the goal is to examine each possibility carefully without overwhelming Claude with too much complexity at once, giving each one a separate request is a strong fit.

**Will the list of options grow?**
The pattern scales well. A new option or criterion, such as an additional material type, does not complicate the sub-tasks that are already in place.

**Does total time matter?**
Running the sub-tasks concurrently often takes less total time than working through them sequentially. The gain is common rather than guaranteed.

If the first answer is yes, the task is a candidate for parallelization, and each further yes points to a specific advantage the application would get from it.